**Get Token Usage By Dimension: minimal curl call**

Get Token Usage By Dimension, a beta Claude API endpoint, can be called with `starting_at` as its only query parameter. The request uses `curl -G` and a Bearer API key, which must have the `read:analytics` scope or be an Admin API key. With no `group_by[]` and no `time_bucket_width`, one row aggregates the whole range. Organizations with HIPAA readiness enabled get a 400 error.

```bash
curl -G https://api.anthropic.com/v1/organizations/analytics/usage \
    -H 'anthropic-version: 2026-10-21' \
    -H 'anthropic-beta: analytics-usage-cost-2026-08-24' \
    -H "Authorization: Bearer $ANTHROPIC_API_KEY" \
    -d 'starting_at=2026-09-01T00:00:00Z'
```